**The Secret's name never changes in our setup, so what makes the pods pick up a replacement token?** *A secrets tool writes it for us. Helm install of a Claude Enterprise MCP tunnel, and the old connect token leaked.*

The Helm value `tunnel.tokenVersion` does. Changing it to any new value and applying the change restarts the pods. Go in this order:

1. Have the tool write the new connect token into the existing Secret, and confirm that the Secret holds it.
2. Change `tunnel.tokenVersion` and apply.
3. Wait until no old pod is left and each new pod is Ready, which on Helm means connected.

You keep the existing Secret, and the leaked token must never be written back to it. Installs on Argo CD or `kubectl apply` (including Kustomize) follow the Helm instructions wherever the tool has none of its own.